**Detecting a timeout whatever the status code**

A long generation sent through the Messages API may time out during processing, giving a 504, or may hit the server's time limit before any response begins, which can give a 500. Matching on 504 alone would miss the second case. The Claude API labels both with the error type `timeout_error`, so match on that. Long-running requests should use the streaming Messages API.